**Any way to analyze a video with Claude Opus 4.6?**

Yes, by working with frames. You can use Claude Opus 4.5 and Claude Opus 4.6 to analyze a video if you break it up into frames and give those frames to the model as images.

The approach suits these two models because their vision is improved over previous Claude models, particularly when several images are in context at once. For example, to review a screen recording of an app demo, you could split the recording into still frames, pass them to Claude Opus 4.6, and ask what happens across them.